Which folder matters most when a moving company adds its newest VM to the backup and access review? The VM runs the containers that connect Claude to the crew-dispatch server.

In a Claude Enterprise MCP tunnel deployed with Docker Compose, the secrets are in the deployment's `data/` directory. It contains the proxy's TLS key and the connect token that authenticates the tunnel client to Anthropic. It also contains the certificate authority (CA) key, except when you use your own server certificate.

Apply your file-permission and encryption-at-rest controls to that directory. When reviewing accounts, count anyone with access to Docker as having root access. Keep an encrypted backup of `data/`, and take a fresh one after every new CA or new token.